Devon manages operations at a small law office. One partner handles trademark matters, a paralegal tracks the files, and several clients own brands. Devon wonders whether one research tool for Claude could suit all of these people, or whether it assumes a lawyer at the keyboard.

The GleanMark plugin names its audience directly. Its Claude marketplace listing says it is "Built for trademark attorneys, paralegals, brand owners and researchers." GleanMark gives Claude live access to the U.S. trademark record, including USPTO filings and Trademark Trial and Appeal Board (TTAB) proceedings.

All four groups can find relevant questions among those the listing offers. The partner can ask Claude why an application was refused, the paralegal can ask who owns a mark, a client can ask whether a name is taken in a category, and a researcher can ask how many applications were filed in a year.